**Q: Since the model ends up in the URL on `bedrock-runtime`, can I strip `model` and `stream` from the body while I'm manually adding `user_profile_id`?**

Leave them in. With an earlier Anthropic SDK version on Claude on Amazon Bedrock (`bedrock-runtime`), you add `user_profile_id` to the request body yourself so that the request is attributed to an end customer, and that should be your only edit. The SDK constructs the URL from the body's `model` value and, for a streaming call, from `stream: true`.

Take extra care in TypeScript (`body`) and C# (`MessageCreateParams.FromRawUnchecked()`). In those two SDKs the option swaps out the whole body, so what you pass must contain every field of the request, including `model` and any `stream: true`, next to `user_profile_id`.